**Why Claude Code fetched a large build-only submodule**

Users who add your Claude Code marketplace may end up with a large git submodule that only your build needs. In v2.1.295 or later, Claude Code fetches all submodules of the repository once a single plugin file points to a path within any one of them, provided the plugin sits directly in the directory holding `.claude-plugin/`. Relocating it to a subdirectory is the fix for such a plugin at the marketplace root.